**The signed BAA outranks API behavior**

The signed Business Associate Agreement (BAA) officially determines which Claude API features are covered under HIPAA readiness, and a request that succeeds doesn't prove coverage. Before protected health information (PHI) goes through a feature, check the BAA along with the HIPAA Implementation Guide at `trust.anthropic.com/resources` and the feature eligibility table. Review the PHI handling guidelines as well, since some features restrict where PHI can appear.